Region selection for an Enterprise Frontier Safeguards (EFS, in beta) customer-owned storage bucket and its KMS key is limited to seven AWS regions. In the US they are `us-east-1` (the recommended one), `us-east-2`, and `us-west-2`. The others are `eu-central-1`, `eu-west-1`, `ap-northeast-1`, and `ap-southeast-2`. Once chosen, a bucket's region can't be changed. It determines where the bucket's objects are stored and has no effect on where model inference runs or where Anthropic processes your data.